Certain product requirements are limits rather than preferences. A flow in a Claude app that "must answer in under 10 s" has one, and an eval that tracks only answer quality would not show whether it is being met. For that reason, the step of picking per-case measurements such as latency, cost and output length (the side-channel metrics) should include asking whether any of them has such a limit, known as a hard product ceiling.